**Q: Where do I create a self-hosted environment for Claude Code without the guided setup? Is it a CLI command?**

A: In the manual setup, creation happens on claude.ai rather than in the terminal. Open the **Cloud environments** page in admin settings, at claude.ai/admin-settings/cloud-environments. Find **Self-hosted environments**, select **New**, give the environment a name, and select **Create**.

Self-hosted environments, which run Claude Code cloud sessions on infrastructure your organization operates, are in public beta on Team and Enterprise plans. If you see no **New** button, check whether an Owner has turned on **Allow self-hosted environments** on that same page, because the button doesn't appear until that setting is on.